# One handler for task creation and completion (TypeScript Agent SDK)

Logging both the creation and the completion of tasks takes a single function in the TypeScript Agent SDK, because the two events share a field set. `task_id` and `task_subject` are always present, while `task_description`, `teammate_name` and `team_name` can be absent. Avoid `team_name`, the team name derived from the session, since it has been deprecated from v2.1.178 on and is due for removal. The value of `hook_event_name`, `"TaskCreated"` or `"TaskCompleted"`, separates `TaskCreatedHookInput` from `TaskCompletedHookInput`.

```typescript
function logTask(input: TaskCreatedHookInput | TaskCompletedHookInput) {
  console.log(input.hook_event_name, input.task_id, input.task_subject);
}
```